**Asking for a code before work begins**

At an accounting firm, staff forget to label their standalone Claude conversations, and the operations manager is tired of sending reminders.

On Claude Enterprise, an Owner can require a tag, a category such as `cost_code`, by opening its Tag settings and setting Chats and sessions to "Required." Up to five tags can be required on chats and sessions, and each must be set to "Predefined values only," so users pick from the organization's list.

Claude then asks for a value before the first message of a new chat, Cowork task or Claude Code session (version 2.1.345 or later in the terminal and VS Code), and when someone creates a routine. It doesn't ask in existing chats or in projects, where the project's tags apply. The request is a prompt, not a block, so some work can still go untagged.